Mei's draft brand guide for her tutoring company lists twelve adjectives and nine themes. Writers read "friendly" in opposite ways, and nobody knows which theme comes first.

The Brand Voice Documentation Framework in the `brand-review` skill of Anthropic's Marketing plugin sets tighter limits. It calls for 3-5 voice attributes, the qualities that define how the brand communicates. Each is defined by what it means in practice, what it does not mean, and an example; the "does not mean" part is there to prevent misinterpretation. The framework also calls for 3-5 core messaging pillars, the key themes the brand consistently communicates, along with the hierarchy of those messages and how each pillar connects to audience needs. Mei would cut both lists to at most five, spell out what "friendly" excludes, and rank her themes.